**Q: I'm new to SOX work and people keep mentioning the worst category of control problem. What is it, and how does Anthropic's finance plugin define it?**

You are hearing about a material weakness. The audit-support skill in Anthropic's finance plugin, which supports SOX 404 compliance, defines it as "a deficiency, or combination of deficiencies, such that there is a reasonable possibility that a material misstatement of the financial statements will not be prevented or detected on a timely basis." Two points in that wording matter. Several deficiencies taken together can qualify, and the threshold is a reasonable possibility. A significant deficiency ranks below it, since the skill describes that category as less severe than a material weakness. Qualified financial professionals should review any such classification.